The maintainer of a library's catalog system wants Claude to search holdings on a private server. She learned that she must act as her own signing authority for the connection, and she has never made one.

MCP tunnels on Claude Platform (research preview) use a proxy whose TLS certificate is signed by a certificate authority (CA) she controls. The Docker Compose quickstart creates that CA with OpenSSL 1.1.1 or later, here for macOS or Linux:

```bash
openssl req -x509 -newkey rsa:2048 -nodes \
  -keyout data/ca.key -out data/ca.crt \
  -days 3650 -subj "/CN=mcp-tunnel-ca" \
  -addext "basicConstraints=critical,CA:TRUE" \
  -addext "keyUsage=critical,keyCertSign,cRLSign" \
  -addext "subjectKeyIdentifier=hash"
```

The command yields an RSA 2048 key in `data/ca.key` and a certificate valid for 3650 days in `data/ca.crt`. She signs the proxy's server certificate with this pair and adds `data/ca.crt` to the tunnel in the Claude Console.